**Translating product requests into `ExpiresInSeconds` values**

Teams describe file lifetimes in everyday language, while the Claude Files API takes seconds. In the Claude API Go SDK (1.65.0 or later), `ExpiresInSeconds` is the field of `anthropic.FileUploadParams` that sets when an uploaded file expires. It allows whole seconds from 3,600 to 7,776,000, counted from the moment of upload.

| Request | Seconds | Within the range? |
|---|---|---|
| "Half an hour" | 1,800 | No, the shortest lifetime is 1 hour |
| "One hour" | 3,600 | Yes, the minimum |
| "One day" | 86,400 | Yes |
| "Thirty days" | 2,592,000 | Yes |
| "Ninety days" | 7,776,000 | Yes, the maximum |
| "One hundred days" | 8,640,000 | No |

The chosen integer is wrapped in `anthropic.Int`. For the one-day row, with `report` holding an opened PDF:

```go
temporary, err := client.Files.Upload(ctx, anthropic.FileUploadParams{
    File:             anthropic.File(report, "report.pdf", "application/pdf"),
    ExpiresInSeconds: anthropic.Int(86400),
})
if err != nil {
    log.Fatal(err)
}
fmt.Println(temporary.ID, temporary.ExpiresAt)
```

The last line prints the file's ID and its expiry time.

Three kinds of request can't be met by picking a number alone.

"One day after the last use" doesn't fit, because the clock runs from the upload.

"One day, and we'll extend it if the review runs late" doesn't fit either. The expiry can't be changed afterward, and a message request that references the file after it has expired fails. The value should cover the latest message that will need the file.

"One day, so it's certainly gone by tomorrow" mistakes what the field does. Expiry is not a guaranteed-deletion control. Anyone planning to rely on it for data handling should first read File expiration at `https://platform.claude.com/docs/en/build-with-claude/files.md`.